A Model Context Protocol (MCP) server may need a client capability, such as elicitation, to process a request, and find it absent from the request's `clientCapabilities`. Specification version 2026-07-28 has the server report this with code -32021, and for HTTP it makes `400 Bad Request` the mandatory status of that response. The constant holding -32021 is `MISSING_REQUIRED_CLIENT_CAPABILITY`, and the error response itself is the `MissingRequiredClientCapabilityError`.